**Q: What format should program data be in for Claude to chart it?**

Upload it to the Claude app as an XLSX or CSV file, with a column for each metric you track. Three kinds of information belong in the file. The first is time periods, which can be quarters, months or years. The second is program names. The third is the specific measurements your stakeholders care about, such as participants enrolled, completion rates, satisfaction scores or cost per participant. Completeness matters: the more complete your data is, the richer Claude's analysis and visualizations will be. If the board will ask about learning outcomes, for example, include pre-test and post-test averages in the file along with the enrollment counts.